`baa_confirmation_required` can come back from the Claude Platform Admin API in response to a request that creates an Enterprise Frontier Safeguards (EFS) workspace linked to a customer. It means the platform company should create that workspace in the Claude Console. There, an Organization Admin follows **Create workspace** on the Workspaces page and picks the customer's bucket for both storage settings, along with any key that was registered.